Claude Commerce Agents is Anthropic's `anthropics/commerce-agents` repository, which holds a shopping agent and a merchant agent. Its code calls the Anthropic API by default. Each runtime path has a single place where a deployment can redirect it to GCP Vertex AI, AWS Bedrock, Microsoft Foundry, or an in-house gateway. The deployment guide, `docs/deployment.md`, covers both roles. Its examples use the shopping names, and three merchant names substitute one for one:

```
MerchantAgent
merchant_agent_sdk
merchant-agent/managed-agents/
```